**I'm writing a job that checks now and then for new compliance review notices from Anthropic. What's the right way to pick up only the new ones?**

Poll `GET /v1/compliance/review/notices`, the List Review Notices endpoint of the Claude API's beta Compliance API, using `created_at` (the time Anthropic sent a notice) as your bookmark:

1. Store the largest `created_at` you have read so far.
2. On the next poll, send that value as the at-or-after filter, `created_at[gte]`.
3. Read every page of results, following `next_page` until it is null.
4. Match results by `id`, because this filter also returns slightly older notices that you may have seen already.
5. Save the new largest `created_at` only after the last page, never partway through.